**Choosing an arm: no clock, pressure or budget**

The Claude Cookbook notebook "Multi-agent teams under latency pressure and budgets" (published September 18, 2026) builds a team in Python on the Messages API: a lead agent that spawns helper agents to work in parallel. Its entry point, `run_team`, runs the team in one of three configurations, called arms.

- **Baseline.** `run_team(question)` uses the stock prompts and shows no clock. Use it as the point of comparison.
- **Pressure.** `latency_pressure=True` shows each agent a clock line with the team's elapsed time, such as `[elapsed 252s]`, and appends one sentence to the lead's task and to every helper's brief: "Time matters here: do not spend time that can be avoided, and the earlier a correct result is obtained, the better." The authors tried a number of phrases and kept this one as an acceptable balance between latency and quality. Pick it when sooner is better.
- **Budget.** `latency_budget_seconds=N` puts a second number on the clock, as in `[elapsed 252s / 600s]`, and adds no words to any prompt. Pick it when the team should pace itself against a time allowance.

```python
baseline = await run_team(question)
pressured = await run_team(question, latency_pressure=True)
budgeted = await run_team(question, latency_budget_seconds=600)
```

The arms never mix. Asking for pressure and a budget in the same call raises a `ValueError`. A budget under 1 raises one too, because the value counts seconds.

Neither the lead's system prompt nor the helpers' mentions time, so the single sentence is the only wording that separates pressured prompts from stock ones.

The notebook defaults to `claude-fable-5-1`. The approach has not been fully tested on Claude Opus 5 and earlier models, so the effect may vary if `COOKBOOK_MODEL` is changed.